**What should an A/B run for a thinking change measure?**

*My teammate and I disagree. He says latency is the only metric we need when adjusting how much Claude reasons. I suspect there's more to it.*

You're right: latency is one of four. Under adaptive thinking, Claude decides per request whether to think and how much, so a new effort level or prompt line can shift several things at once. Before shipping, send the same requests with the change and without it, then compare:

- how often Claude thinks
- output tokens
- latency
- answer quality

Using identical requests on both sides keeps the comparison fair. For the thinking measurement, read `thinking_tokens` under `output_tokens_details` in each response's `usage`, and follow it over a sample of real traffic to see what the change did.